# The Response to Update Federation Rule in the Claude API

A federation rule in the Claude API is an authorization rule that binds an external OIDC identity to Anthropic. It evaluates match conditions and mints an OAuth access token for a target service account. Administrators change a rule with the Update Federation Rule endpoint, `POST /v1/organizations/federation_rules/{federation_rule_id}`, which performs a partial update. The call requires an OAuth access token with the `org:admin` scope, obtained from `ant auth login --scope org:admin` or from a workload identity federation rule. Admin API keys are not accepted.

When the update succeeds, the endpoint answers with HTTP 200 and a JSON `FederationRule` object. Two fields say what the object is. The `type` field holds `"federation_rule"` in the example response, and the `id` field holds `fdrl_01SDCCSbTxrXDpWc1phhtcfK`, an identifier that begins with `fdrl_`.

The example 200 response has twenty top-level fields, which can be grouped by purpose:

| Purpose | Fields |
|---|---|
| Identity | `id`, `type`, `name`, `description` |
| Issuer | `issuer_id`, `issuer_name` |
| Matching | `match`, `attributes` |
| Minted token | `target`, `oauth_scope`, `token_lifetime_seconds` |
| Workspaces | `applies_to_all_workspaces`, `workspace_id`, `workspace_ids` |
| Lifecycle | `created_at`, `created_by_actor_id`, `updated_at`, `updated_by_actor_id`, `archived_at`, `archived_by_actor_id` |

Some sample values should not be copied into a request. The example shows `token_lifetime_seconds` as `0`, while an update accepts only 60 to 86400. It also shows `attributes` as `{"foo": "string"}`, although `attributes` is not yet supported and any non-empty value in a request is rejected with 400.